**What is in the Claude Opus 4.8 prompting guide?**

*A teammate wrote notes from the Claude Sonnet 5 guide. I work on Claude Opus 4.8. Would my guide's topic list have anything that theirs lacks?*

One item: subagent control. "Prompting Claude Opus 4.8" covers six topics:

1. Response length
2. Effort and thinking-depth calibration
3. Tool use triggering
4. Literal instruction following
5. Subagent control
6. Design and frontend defaults

"Prompting Claude Sonnet 5" lists the other five and frames them as differences from Claude Sonnet 4.6. Matching headings are no substitute for reading your own guide, though. Treat a technique that names Claude Sonnet 5 as measured on Claude Sonnet 5, and run it through your own evaluations before applying it to Claude Opus 4.8.